An application written in Rust that gives Claude tools must execute the tool calls, send back the results and keep track of the conversation in its own code, an approach called the manual loop. The Claude API SDKs for Python, TypeScript, C#, Go, Java, PHP and Ruby automate that work with a beta helper named the tool runner, which the Rust SDK does not include.